A hotel group building a concierge chat on Amazon Bedrock wants to add instructions mid-stay, such as a pool closure, and plans on Claude Opus 5.6.

The fitting feature is the mid-conversation system message, a `role: "system"` entry appended to `messages`. On Amazon Bedrock it is available through the Messages API for Claude Fable 5.1, Claude Mythos 5.1, Claude Fable 5, Claude Mythos 5, Claude Opus 5.5, Claude Opus 5, Claude Opus 4.8, Claude Sonnet 5.5, and Claude Haiku 5.5. Claude Opus 5.6 is absent from that list, as are Claude Fable 5.2, Claude Mythos 5.2, and Claude Sonnet 5.6.

The team can pick a listed model such as Claude Opus 5.5. Amazon Bedrock (`bedrock-runtime`) is listed separately; its list does include those four models, through InvokeModel only, not Converse.